**Q: I typed "show me a gift pyramid" in Claude and got tiers I could have made myself. What did I miss?**

The wording left out the prospects. In the Claude app, a plain "show me a gift pyramid" tends to produce only the tiers, without a reality check on your pipeline of potential donors. Ask instead for the "qualified prospects I'd realistically need." That phrase is what surfaces the 3-to-1 math, roughly three qualified prospects for each gift you have to close, on top of the gift counts. Try something like: "Show me what the gift pyramid needs to look like for a $2M campaign, meaning how many donors at each tier and how many qualified prospects I'd realistically need behind each one."